A Claude Code plugin's manifest, `plugin.json`, sorts links by what they lead to. Source code goes under `repository`, the author's personal website under `author.url`, and an issue tracker is included in the documentation. A link to the documentation site, project homepage, detailed usage guide or installation instructions has its own place, which Anthropic's plugin-dev manifest reference defines as the `homepage` field, a string holding a URL.

```json
{
  "homepage": "https://docs.example.com/plugins/my-plugin"
}
```